Sofia is writing the gateway change request that will keep other agencies' Claude for Government accounts off her library system's network. Her draft has a single line, "add the allowlist header," and the change board wants exact steps.

Tenant restrictions in Claude for Government require the network appliance to do two things on every request to the Claude for Government domains:

1. **Remove** any `Anthropic-Allowed-Tenant-Ids` header that arrived from the client.
2. **Set** a single `Anthropic-Allowed-Tenant-Ids` header to the allowlist value, which is a comma-separated list of permitted tenant IDs.

The order matters: the incoming header has to be removed before the appliance sets its own. Without removal, a client's own value can reach the server alongside the appliance's value. Most secure web gateway products offer a "set" or "overwrite" action that performs both steps at once.